Demanding reasoning and agentic work with a long horizon have a model built for them, and any customer on the Claude API is allowed to use it. The statement about all customers applies to the Claude API, so availability on other platforms should be checked separately. The model is Claude Fable 5.2, and the ID that a Claude API request uses for it is `claude-fable-5-2`.